A newsroom's fact-checking tool searches the web by day and reprocesses archives in bulk at night. Its developer is designing a settings form and plans to show identical fields for every kind of limit.

The form needs different fields per group, because the Set Workspace Rate Limits endpoint in Claude Platform's Rate Limits API ties settable limiter types to `group.type`. A `web_search` group takes only `tool_uses_per_second`. A `batch` group takes only `requests_per_minute`.

A "reset" button is simpler. Clearing, done by sending a `null` value so that the workspace inherits the organization's value, works for any settable limiter type on any `model_group`, `web_search`, or `batch` group. This body is valid on all three:

```json
{
  "limits": [
    { "type": "requests_per_minute", "value": null },
    { "type": "tool_uses_per_second", "value": null }
  ]
}
```

Clearing a type without an override changes nothing. Admin API credentials are required, and the endpoint is unavailable on Claude Platform on AWS.